**Server-managed settings or an MDM policy added after a hook**

Server-managed settings and a Claude Code mobile device management (MDM) policy can change which managed settings Claude Code applies on a remote machine: by default it selects one managed source by rank and ignores most keys in lower-ranked sources. If an organization starts to deliver either one after adding a hook to the managed settings of a Claude Desktop SSH remote machine, the administrator should check again how the managed settings combine and repeat the hook test.